Moving an MCP tunnel from local testing to production on Claude Platform, where tunnels are in research preview, starts with where it will run. The quickstart setup is only the shortest path for a local trial. For a single host, there is a hardened deployment, usable whether or not programmatic access is set up, built on Docker Compose. For a Kubernetes cluster, where credentials are managed automatically, the deployment to use is Helm.